**`typing.Annotated` support in `@tool` and `create_sdk_mcp_server`**

`typing.Annotated` became supported by the `@tool` decorator and by `create_sdk_mcp_server` in version 0.1.52 of the Claude Agent SDK for Python. With this support, a developer defining a tool could attach a description to an individual parameter, and that per-parameter description appeared in the JSON Schema. The release listed the feature as annotated parameter descriptions.